Kwame is writing a Python helper that sends a lengthy equipment manual to Claude on Amazon Bedrock as a user message. Technicians trigger it many times in quick succession, and he wants Claude to stop redoing the same work on the manual. He is unsure where in the message the setting for that belongs.

Prompt caching is switched on inside the message's content list. He adds a cache point, a separate part that tells Claude to cache the work for everything ahead of it, directly after the text part:

```python
user_message = {
  "role": "user",
  "content": [
    {"text": "..."},
    {"cachePoint": {"type": "default"}}
  ]
}
```

The manual's text replaces the `"..."` placeholder. Order matters, because only content before the `cachePoint` part is cached. The content also needs to reach 1024 tokens, and later requests must repeat it exactly within the 5 minutes that the cache lives.